Whether a company deserves a higher or lower multiple than its peers depends on three things: its revenue growth against the peer median, its EBITDA margin against the peer median, and its market position. One illustration with invented figures has growth of 17% versus 17% and margin of 23% versus 23%, and it ends with "Apply median multiple (no adjustment)". This premium/discount justification is an instruction to Claude in Task 3 (Valuation Analysis) of the initiating-coverage skill, which belongs to the equity-research plugin in Anthropic's anthropics/financial-services repository.